The "Connect to GitHub" option on the Browse tab of claude.ai's plugin marketplace dialog signs you in to github.com. That sign-in grants no access to repositories on GitHub Enterprise Server (GHES), the self-managed GitHub instance supported for Team and Enterprise plans. The dialog also does not point to the GitHub Enterprise connect flow, so a GHES account has to be connected elsewhere, such as the repository picker on claude.ai/code.